Drone firmware changes often, and the setup assistant at a hobby-drone shop used to read the manufacturers' latest manuals while it ran on the hosted service. The shop is now moving it to a self-hosted Claude Managed Agents server and also wants a second agent that researches new camera models.

Both jobs match the `web_search` and `web_fetch` tools. They suit agents that research a topic or read current documentation, and they let agents moved from the hosted service keep their web access. On a self-hosted server they are off by default, so the operator enables them in the settings file and applies the change:

```yaml
web_tools:
  enabled: true
```

The fit has a condition. The inference provider runs these tools, and queries and URLs can carry session text outward. If queries and URLs must stay under the shop's control, its own MCP server is the alternative.